The design-elevation Skill is a Claude Academy example of a reusable instruction package that Claude creates to raise the quality of visual work. Its main file is design-elevation/SKILL.md, and five reference files support it. DESIGN_INTERROGATION.md contains questions that Claude runs before delivering a design. TECHNIQUE_CATALOG.md lists 400+ visual techniques organized by what they achieve. REFERENCE_LIBRARY.md collects design exemplars. ELEVATION_PROTOCOL.md lays out an 8-phase refinement process. DESIGN_PHILOSOPHY.md gives principles for balancing expertise with restraint.